A sneaker-resale marketplace is clearing two abandoned Slack channels with Terraform, and both removals come back refused. The developer's script retries them the same way, without success.

The Claude Tag API (beta, for Claude Enterprise organizations only) refuses channel removals for different causes, and each has its own fix.

The first failure carries the error code `slack_channel_enabled`, meaning Claude is on in that channel. Applying `enabled = false` first clears the way for the removal.

The second is a `400` with no code. That channel has a setting that stops the API from removing it, and switching Claude off makes no difference. The developer stops managing the channel in Terraform, for example with a `removed` block, and asks an organization owner to remove it in claude.ai.